**Why prefix lists for a Claude model can disagree**

The routing prefixes available for a Claude model on Amazon Bedrock, such as `us` or `eu`, can grow after launch, because AWS adds them during the model's life. Anthropic's model table may therefore not match what AWS publishes. To see which inference profile IDs work in which regions, and whether a region accepts the unprefixed base model ID, look up the model in AWS's Anthropic model cards.